A support engineer at a small software agency keeps getting the same handful of questions from colleagues who build apps that run inside Zoom. She wants a short list of the problems people hit most often, so she can work through them in order.

The partner-built Zoom plugin for Claude, in the anthropics/knowledge-work-plugins repository on GitHub, has such a list. The plugin helps plan, build and debug Zoom integrations, and its Zoom Apps SDK skill includes a troubleshooting file titled "Forum-Derived Top Questions (Zoom Apps)". The file is a checklist of the most common forum questions about the Zoom Apps SDK.

She finds it at `partner-built/zoom-plugin/skills/zoom-apps-sdk/troubleshooting/forum-top-questions.md`. It covers routing questions to ask first, apps that won't load or show a blank panel, the "zoomSdk redeclaration" failure with the CDN, and confusion about authentication.